User-defined tools in the Claude API need a name, a description and a JSON Schema for their inputs, but the server-side tools for searching the web and retrieving pages are declared with much less. A type and a name are enough for each, placed in the request's `tools` array. Page retrieval uses the type `web_fetch_20260318` with the name `web_fetch`, and searching uses the type `web_search_20260318` with the name `web_search`:

```json
[
  { "type": "web_fetch_20260318", "name": "web_fetch" },
  { "type": "web_search_20260318", "name": "web_search" }
]
```